**Infor M3 status codes: numbers or names**

Infor M3 status values do not come back in one consistent form. The ERP connector file of the Claude for Manufacturing plugin (`shared/erp-connectors.md`) says they arrive as either numbers or names. Its example is a purchase order searched with the name `Put-away`, which can return with the status `"75"`. Because of this, the plugin's skills are told to key their status logic on the code.